**Duplicate executions. The same custom tool call ran twice in my async tools session. Why?**

Most likely your client acts on both the call's event and an idle event that lists it. In Claude Managed Agents (beta) with async tools, which let the agent work while calls run, `session.status_idle` can name a call you've already begun. When nothing else is running while your tool works, the session goes idle with `requires_action` and puts the call's event ID in `event_ids`:

```text
agent.custom_tool_use      E1, deploy
session.status_idle        requires_action, event_ids: [E1]
```

Here `E1` is the ID of the call's event. A client that started `E1` on the first line can ignore the second. Track which calls you've started, and run every call exactly once.